**I've shipped a few tool-using agents, and my understanding is that Claude reasons once up front, then loses that reasoning by the next turn. Is that right?**

No. With thinking, Claude's reasoning before it answers, an agent built on Claude Platform can reason between tool calls, and it can carry that reasoning from one turn into the next. The example "Build an agent that thinks across tool calls" shows both with a small inventory agent.

Your code has a part in this. Store the thinking blocks from Claude API responses and send them back, which is required during a tool loop. Outside a tool loop it's recommended, because models that keep earlier blocks use that reasoning. Which earlier blocks are kept depends on the model, and the "Thinking context and caching" reference covers that per model.